A logistics agent is tracking route optimizations for two depots. One Claude response is cut off by `max_tokens` in the middle of a tool call, so the developer drops it. Then the second depot's job reports back, and she has to decide where its result belongs.

With async tool calls on the Claude API, leaving a response out of `messages` (a truncated one like this, or an empty one) means that the last `user` message sent is still the end of the list. The new result goes into that same message.

A message may hold only one result per call, so check its contents. Here it has nothing for the second depot's call, so she simply adds the new `tool_result`, whether running or final. Every other block stays untouched. That includes an answer to a wait call, which stays even beside a new result because it records how that wait ended.